The Zoom plugin for Claude, a partner-built plugin in anthropics/knowledge-work-plugins, names three symptoms in its Meeting SDK Web reference on SharedArrayBuffer and gallery view. One is the error "SharedArrayBuffer is not defined". Another is the message "Your browser doesn't support gallery view". The last is performance degradation on certain machines or browsers. The reference ties these symptoms to missing cross-origin isolation in the Zoom Meeting SDK Web app.